**The 429 error and paging with a tenant usage key**

A 429 error is what Claude for Government returns when a request sent with a tenant usage key goes over the rate limit. Tenant usage keys (beta) read usage and estimated cost across a tenant's organizations through the Analytics API, and they are limited to six requests per minute across the tenant's keys. Paging counts toward that figure, because each page of results takes one request.